After merging two branches of a comic-book script formatter, a developer finds that the client setup now holds both a short Azure name and a full web address for the model service. He wonders which one wins.

He should remove one. In the Anthropic SDK's client for Claude in Microsoft Foundry, `resource` and `base_url` are mutually exclusive. Given `resource`, the name of the Foundry resource, the SDK constructs `https://{resource}.services.ai.azure.com/anthropic/`. Given `base_url`, it takes the full base URL directly. Either of these Python forms is valid on its own:

```python
import os
from anthropic import AnthropicFoundry

key = os.environ.get("ANTHROPIC_FOUNDRY_API_KEY")

# Either the resource name
client = AnthropicFoundry(api_key=key, resource="example-resource")

# Or the full base URL
client = AnthropicFoundry(
    api_key=key,
    base_url="https://example-resource.services.ai.azure.com/anthropic/",
)
```